A developer who hopes to fetch Zoom data through GraphQL cannot assume that everything exposed over REST can be reached that way, because only some Zoom REST resources are available there. This caution comes from the `graphql-queries.md` example in the `rest-api` skill of the Zoom plugin for Claude, which advises thinking of GraphQL as an alternative surface for queries. The plugin is partner-built and lives in the anthropics/knowledge-work-plugins GitHub repository.